**How do I archive an MCP tunnel through the Admin API?**

The beta Archive Tunnel endpoint in the Claude Admin API does this with `POST /v1/organizations/tunnels/{tunnel_id}/archive`. Put the tunnel's ID in the `tunnel_id` path parameter; tunnel IDs look like `tnl_01Hx9Kp2RtQvMn3sWbYdLcF8`.

Two cautions apply before you call it. First, archival is irreversible, so confirm that the ID points at the tunnel you mean to retire. Second, this endpoint is deprecated. It has been superseded by `/v1/tunnels` on the Claude API and will be removed after a migration window, which makes it a choice for existing integrations only. New code should be built on `/v1/tunnels`.